**The Anthropic account team and failed MCP tunnel verification**

Your Anthropic account team is the contact for cosign verification failures that you can't clear on a Claude Enterprise MCP tunnel chart or image. Two situations qualify. One is any error besides `tuf refresh failed` and `no signatures found`. The other is `no signatures found` persisting after you have confirmed cosign version 3 or later, the public address on `us-docker.pkg.dev`, and a digest that matches the MCP tunnel releases list. Leave the chart or image uninstalled and don't run it.